Runlayer is an AI security and enablement platform powered by Claude. It is listed in the agents and products section of the Claude Marketplace. Enterprises use Runlayer to discover, secure and manage AI clients across the organization. Its listing names five capabilities: Runlayer Agents, Skills and Connectors, Shadow AI Discovery, an MCP & LLM gateway, and Runtime Security.